A staff member at an events agency starts a task, and the company check that should run on her first message doesn't fire. The administrator, Olu, installs that check as a plugin through Claude Code managed settings for Claude Desktop on 3P, and his file has no `env` block.

The check is a hook, which runs at a set point in a session. Without `CLAUDE_CODE_SYNC_PLUGIN_INSTALL`, a session can start without the plugin's hooks. Olu adds the variable to the managed settings, alongside the `extraKnownMarketplaces` and `enabledPlugins` entries that install the plugin:

```json
"env": {
  "CLAUDE_CODE_SYNC_PLUGIN_INSTALL": "1"
}
```

With the variable set, each new task and Chat conversation clones the marketplace before its first reply, so Olu keeps the repository small. If the clone fails, the session still continues without the plugin and its hooks, and nothing in the conversation reports it.